**Object fields in `ant`: body or flags, not both**

An object field, such as `model` on `ant beta:agents create` (Managed Agents, beta), should be set in exactly one place when using Anthropic's `ant` CLI for the Claude API: the stdin body or the flags. If both set it, which side wins can depend on the `ant` version. This differs from top-level scalars and arrays, where the flag wins.

```sh
ant beta:agents create --name "Researcher" --model '{id: claude-sonnet-5-6}' <<'YAML'
system: "@./prompts/researcher.txt"
YAML
```

Here `model` appears only as a flag, and the body leaves it out.